Seeing no restriction or ban on an end customer's user profile doesn't always mean there is none. This applies when the profile was created in an organization on Claude Platform on AWS, whether you use it on that platform or picked that organization over a Claude API one for Amazon Bedrock or Claude Models on Google Cloud (Google managed). In each of those setups, restrictions and bans are not always reported by the profile's enforcement fields.